During code review for a hotel housekeeping scheduler, a teammate spots a secret token pasted straight into the Terraform file that configures Anthropic access. The author argues that it's temporary and that he'll delete the line before merging.

The reviewer is right to object. A key or token should never be written in the provider block of the Anthropic Terraform provider, because anything written there also ends up in plan files.

On the Claude API, he has two ways to supply a credential from outside the block. At a terminal, `ant auth login` creates a profile and makes it active, so the provider finds it. In a pipeline, Workload Identity Federation uses a profile selected with `ANTHROPIC_PROFILE`. If the configuration should always use one particular profile, the block can name it with `profile = "housekeeping"`, which holds no secret.